**Q: Can I run both the web import and the zip import on my new computer? I did, and one chat now shows up twice, which has me confused.**

Running both is allowed. In Claude Desktop, you can use the Claude for Government Web import and a zip file import on the same new computer. If you clicked **Import as my own** for the zip file, a conversation that's in both imports appears once.

Your doubled chat probably falls under the exception. A conversation that you continued on the old computer can appear twice: once as it was in the web app, and once with your later messages. The copy with the later messages reflects the work you did on the old computer.